**Q: I'm new to Claude's Messages API. How do I let my model get a second opinion from a smarter one, and can I put limits on that?**

Add the advisor tool (beta) to the request's `tools`. Its type is `advisor_20260301`, and its `model` field names the advisor, the model being consulted. The top-level `model` is the executor, which carries out the task. This fragment shows only the fields that set up the pair:

```json
{
  "model": "claude-haiku-4-5-20251001",
  "tools": [
    {"type": "advisor_20260301", "model": "claude-opus-5-5"}
  ]
}
```

For control, the tool takes `max_uses`, `max_tokens` and caching options. Send the beta header `advisor-tool-2026-03-01`. The advisor's guidance reaches the executor in an `advisor_tool_result` block.